# Reading a Files API Upload Response, Field by Field (Claude Python SDK)

One call in the Python SDK places a file in Anthropic's storage through the Claude Files API. Here `client` is the SDK client, and the `file` argument is a tuple of three items: the filename, a handle opened in binary mode, and the MIME type.

```python
uploaded = client.files.upload(
    file=("document.pdf", open("/path/to/document.pdf", "rb"), "application/pdf"),
)
file_id = uploaded.id
print(file_id)
```

The API answers with a file object:

```json
{
  "id": "file_011CNha8iCJcU1wXNR6q4V8w",
  "type": "file",
  "filename": "document.pdf",
  "mime_type": "application/pdf",
  "size_bytes": 1024000,
  "created_at": "2025-01-01T00:00:00Z",
  "downloadable": false,
  "expires_at": null
}
```

The `id` is the value to keep. Python code reads it as `uploaded.id`, and later requests pass it as `file_id`. The `type` field holds `"file"`. Four more fields describe the upload: `filename`, `mime_type`, `size_bytes` and `created_at`.

The last two fields affect design. First, `downloadable` comes back `false` for anything that you upload yourself. Downloads are limited to files that skills or the code execution tool created, so the PDF above cannot be fetched back through the Files API.

Second, `expires_at` can be `null`, as it is in this response. It relates to retention: a file stays stored until someone explicitly deletes it or it reaches its configured expiration. The Files API is not eligible for zero data retention (ZDR).